`runner.params[:messages]` holds the message history of the Ruby SDK tool runner (beta) for the Claude API, and it is where an application finds tool results. The Ruby runner has no hook that returns them. Once `runner.next_message` returns, the turn's tools have already run and their results sit in the final entry, a user-role message. The next request has not yet gone out, so the results can be checked before Claude receives them.

```ruby
message = runner.next_message
tool_results = runner.params[:messages].last
```